# Design note: controls that limit a Claude Developer API key

A Developer API key calls Claude, and several separate controls bound what it can do. A team planning key management should know which question each one answers.

**For how long?** An expiration chosen at creation limits the time a leaked key stays usable.

**From where?** IP allowlisting limits where a leaked key works. The feature is in beta.

**For which requests?** The owner's role in the workspace matters. When the `anthropic-workspace-id` header names a workspace in which that role doesn't permit the request, the Claude API answers with a 403 `permission_error`, for instance `The account linked to this API key does not have permission for this endpoint.` An owner with the Workspace User or Workspace Billing role can't send Messages requests.

**How is it stopped?** The Claude Console's API keys page (`platform.claude.com/keys/api-keys`) offers a permanent **Delete** and a reversible **Disable**. Plans that count on pressing **Re-enable** later should account for one limit, which is that re-enabling isn't possible while **Allow creating new API keys** is turned off.

An inventory script built on the Admin API can track these actions through each key's `status`:

| Action taken | Reported `status` |
| --- | --- |
| Disabled | `"inactive"` |
| Re-enabled | `"active"` |
| Deleted | `"archived"` |

Deleted keys continue to appear in List API Keys, so the script should expect them.